The tax-season-organizer skill, part of Anthropic's Small Business plugin in the GitHub repository anthropics/knowledge-work-plugins, includes a worked example of a quarterly estimated tax calculation. Its subject is a made-up sole proprietor, Sarah, a freelance graphic designer who asks how much to pay in estimated taxes for Q2. The example runs in four steps: pull the year-to-date profit and loss statement (P&L) from QuickBooks, ask about estimated payments already made, calculate the estimate, and deliver a summary to the user.